`CLAUDE_CODE_PERFORCE_MODE` is a Claude Code environment variable that arrived in version 2.1.98 (April 9, 2026). With the variable set, three tools changed how they treated read-only files: Edit, Write and NotebookEdit. Each one failed on such a file and gave a hint to use this command, instead of silently overwriting the file:

```
p4 edit
```